**Looking for a security control in the wrong place**

No single object in Claude Managed Agents (beta) holds every security control, so it helps to work from the goal. Network reach is an environment matter (`networking.type`). How a stored key is injected and which hosts it serves is configured per environment variable credential in a vault (`injection_location`, `networking`). Site limits go on each web tool (`allowed_domains`), approval rules on each tool (`permission_policy`), and the default on/off state of tools on the agent toolset (`default_config.enabled`). Spending caps attach to sessions and deployments (`budget`).